The Core Maintainers review a Model Context Protocol (MCP) Specification Enhancement Proposal (SEP) in the last step of proposing a protocol change, and the SEP's sponsor is the party that brings it to them. By this stage the author should be a member of the working group and should have access to open pull requests on the specification repository. An author who lacks that access relies on the working group's leads, who open the pull request.